**What a Compliance API session transcript contains**

The Claude Compliance API returns transcripts of local sessions, which run on users' machines, and remote sessions, which run in the cloud. A transcript is a partial record. It carries three things only: user prompts, assistant responses, and tool activity.

Several elements are left out of both kinds. Thinking blocks do not appear, and neither do images or other binary content. Tool definitions and MCP server configuration are also omitted, so a reader sees tool activity without the definitions behind it.

Local session transcripts have further characteristics. Where binary content was omitted, a placeholder `text` block appears in its position. The system prompt is not returned, and a marker message stands in for it. Citation metadata on `text` blocks is dropped.

Some local activity never reaches a transcript. Anything that happens on the device and is never sent to Anthropic, such as local files that Claude did not read, is outside the API. Whole local sessions are excluded when zero data retention is in effect for them. Where an organization has HIPAA readiness enabled, the API excludes local sessions from every product other than Cowork and Claude Code.

Availability also depends on encryption state. When an organization uses a customer-managed encryption key and that key cannot currently be used, requests for local session transcript content return 503 Service Unavailable. The session metadata continues to be listed in that state, so a client can see that a session exists while being unable to read it.